Commits that sit on a repository's default branch have to move before Claude Code can push them for a pull request. One way is to run `git switch -c <branch>` in your shell, which puts you on a new branch. The move is needed because pushing the default branch is something that the `/ship` command never does. It tells you so with the words `you're on the default branch, which /ship never pushes`. From the new branch, repeat `/ship` with the arguments that you gave before.